**Where is the settings key that turns off telemetry in Claude Code?**

*I've gone through the settings.json options looking for some telemetry on/off key and can't spot one. Surely it exists?*

You're looking in the wrong place: Claude Code's switches for usage metrics and error reports are environment variables. There are three of them:

- `DISABLE_TELEMETRY`
- `DISABLE_ERROR_REPORTING`
- `CLAUDE_CODE_DISABLE_NONESSENTIAL_TRAFFIC`

You have two ways to apply them. One is to set them in your shell. The other keeps things in a settings file, where you place the variables under the `env` key. So a settings file can still do the job, only through `env`. The session survey has a settings key of its own, `feedbackSurveyRate`, for turning it off from a file.